A travel agency group's sync job reports "bad organization" for every failure, so the on-call developer cannot tell a typo from a setup problem when listing a branch's Claude add-ons.

The Plugins API for Claude Enterprise separates the two cases by status code. Its `organization_id` query parameter, used on `GET` endpoints to read a linked organization, accepts the organization UUID shown in claude.ai's settings or the `org_`-prefixed form of it. A value in neither format, such as `lisbon-branch`, returns `400`.

A `404` is returned when the named organization is not under the key's parent or the API is not available to it. Availability excludes Claude Console organizations and organizations with HIPAA readiness enabled. A key that can't read linked organizations also gets `404` when it names any organization other than its own.